A developer's crawler, running inside a VM, opens hundreds of HTTPS connections in parallel and some start failing right at the CONNECT step. Its traffic goes through srt-proxy, the standalone proxy of Anthropic's Sandbox Runtime, which terminates TLS on every CONNECT tunnel. At most 256 TLS-terminated tunnels may be open at once. Past that number the proxy answers 503 before it ever sends the 200 that would open the tunnel, with the refusal code `too_many_tunnels` in `X-Deny-Reason`. Slots are also reclaimed from clients that stall: a tunnel has 10 seconds after the CONNECT to finish its TLS handshake, and if it does not, the tunnel is closed and its slot freed. Keeping the crawler within 256 simultaneous tunnels avoids this refusal.